The "Update" button on a GitHub-synced marketplace, in the "Marketplaces" tab of Claude's Organization settings > Plugins & skills (Team and Enterprise), triggers a sync after changes are pushed to the repository. Each changed plugin is saved as a new version, and earlier versions stay in its version history. If an owner enabled "Sync automatically," a sync also runs when a pull request is merged into the default branch, and on a direct push to that branch once the repository's webhook is set up.